**Sending many Claude requests as one asynchronous job in Python**

To turn a loop of synchronous Claude API calls into a single asynchronous job, keep the arguments already passed to `client.messages.create` (model, token limit, system prompt, messages) and move them into a `params` dictionary. Pair each dictionary with a `custom_id` label, collect the pairs in a list, and pass that list as `requests`. The Anthropic Python SDK method that accepts it is the Batch API's `client.messages.batches.create`. Below, `claims`, `MODEL` and `SYSTEM_PROMPT` are your own values.

```python
import anthropic

client = anthropic.Anthropic()

batch = client.messages.batches.create(
    requests=[
        {
            "custom_id": c["id"],
            "params": {
                "model": MODEL,
                "max_tokens": 1024,
                "system": SYSTEM_PROMPT,
                "messages": [
                    {"role": "user", "content": f"Claim {c['id']}: {c['summary']}"}
                ],
            },
        }
        for c in claims
    ]
)
```